Chameleon customers in the European Union who want to put questions to Claude about what they manage in Chameleon Admin have a plugin for that purpose. The questions can concern buildings, apartments and controllers. Access is limited to reading, which means nothing is modified through it. The Claude marketplace lists this plugin under the name Chameleon Control.